**How to get nonprofit pricing for Claude**

These steps apply to Claude for nonprofits, which is offered on the Claude Team and Enterprise plans.

1. **Confirm that the organization qualifies.** Eligible are 501(c)(3) organizations and their international equivalents, K–12 schools, and qualifying healthcare organizations. Four groups are excluded: government agencies, political campaigns, higher education institutions, and healthcare systems.

2. **Verify nonprofit status.** Anthropic's verification partner is Goodstack. Complete its short form; for a Team plan, validation takes 2–3 minutes. If verification runs into a problem, contact Goodstack. An organization that wants Enterprise pricing should contact Anthropic's sales team.

3. **Note which email address was used.** The remaining steps depend on the address entered during verification.

4. **Create a Claude account if none exists.** When that email address has no Claude account yet, create one within 30 days of approval. After that window the approval expires and a new application is needed. Teams that already pay nonprofit pricing are not affected by this limit.

5. **Convert an existing full-priced account.** Being approved does not lower the price by itself. On a Team plan, an owner has to apply nonprofit pricing, and must do so while signed in with the email address used for verification. If the person who verified is not an owner, make that person an owner first and then apply the pricing. For an existing Enterprise plan, or for help with this step, reach out to Anthropic's support team.